Lena manages a three-person team at a design-tools company. She has named a backup contact for urgent problems, and a colleague asks what happens when the backup is asleep too.

The `oncall-setup` skill in Anthropic's oncall-kit repository requires an answer during Phase 2 (Interview). Along with the escalation timeout, Claude asks for the terminal step: what happens if the escalation itself goes unacknowledged. The skill names three possibilities:

- a repeat-page through the pager's escalation policy
- a post to a wider channel
- an explicitly accepted "unattended until morning" posture

The choice belongs to the human. In the skill's words, "The ladder must end somewhere deliberate." Lena's team may accept going unattended overnight, provided that they choose it explicitly. If the questions go unanswered, the skill has Claude never re-ping on its own.